Museum audio-guide kiosks get a software update only once a year, so the contractor who built their question-answering feature on Claude Sonnet 5 needs to know how long the model will stay around. Her current method is a monthly test request to see whether it still replies, which gives no advance warning.

Claude Platform's "Model deprecations" page has the information she needs for planning. It lists the lifecycle status and the retirement commitments for every Claude model:

https://platform.claude.com/docs/en/about-claude/model-deprecations

Claude Sonnet 5 (`claude-sonnet-5`) was released on June 30, 2026. Its status is Active (legacy), and its retirement is not sooner than June 30, 2027. That date is the earliest possible retirement. She can compare it with the kiosks' update calendar and schedule a move to Claude Sonnet 5.6, the current Sonnet model, which Anthropic suggests considering. The same page covers any other Claude model that she adopts later.